**`meeting.rtms_stopped`, `webinar.rtms_stopped` and `session.rtms_stopped`**

These three Zoom webhook events are sent when an RTMS stream ends, for a meeting, a webinar and a Video SDK session respectively. Each payload has `account_id` and an `object`. The meeting and webinar events put `meeting_id` and `rtms_stream_id` in that object, whereas the Video SDK event has `session_id` and `rtms_stream_id`. The Zoom plugin's RTMS webhooks reference gives this meeting example:

```json
{
  "event": "meeting.rtms_stopped",
  "payload": {
    "account_id": "account_id",
    "object": {
      "meeting_id": "meeting_id",
      "rtms_stream_id": "stream_id"
    }
  }
}
```